Staff at a logistics firm report that Claude suddenly stopped remembering their work, and Viktor, an administrator, wants to know whether an owner changed something. He is also asked whether he can trace an employee's changes to their own remembered details. The firm runs Claude's legacy memory experience, as a small number of Team and Enterprise organizations still do.

Audit logging answers the first question, on Enterprise plans only. The system logs when owners enable or disable org-level memory toggles, so on Enterprise Viktor can check for such an event. Standard conversation access logging also applies to the memory synthesis, the summary Claude builds from chat history.

The second request can't be met through audit logs, because individual user memory edits are not logged. If the firm were on a Team plan, audit logging would not be available.